Claude Models on Google Cloud (Anthropic managed), the Anthropic-operated offering that brings the full set of Claude Platform features to Google Cloud customers, was available with two kinds of endpoint when Anthropic announced its general availability on October 22, 2026: US and Global. Anthropic described this as the availability "currently" in place, so the pair reflects the offering as of that date.